**`action: "cancel"` in MCP elicitation**

`action: "cancel"` is one of three elicitation response values in the Model Context Protocol (MCP), specification version 2026-07-28. It signals that the user dismissed a server's request for information without making an explicit choice. Examples include closing the dialog, clicking outside it, pressing Escape, or the browser failing to load. A response with this value typically omits the `content` field:

```json
{
  "action": "cancel"
}
```

It differs from `"decline"`, which records that the user explicitly refused the request.